# A tour of the rearranged app: Claude Desktop v18.35363.2, third-party deployments

Everything on this tour came with the release of 2026-12-04 and was noted for third-party deployments, meaning Claude Desktop set up with a third-party provider.

**First stop: Settings.** The release gave Settings the layout used on claude.ai. Pages were regrouped and some were renamed. The page formerly called System, for example, became Desktop app. Browsing plugins moved as well: the path became Customize > Plugins > Discover, in place of the Directory dialog.

**Second stop: Settings > Usage.** People who sign in to a Claude apps gateway began to see their spend limit here, provided that the gateway reports one. The page also has a "This month" range. A total appears where cost estimates are on.

**Third stop: Keyboard shortcuts.** This new Settings page exists where the Code tab is on. A shortcut leads straight to it:

| System | Keys |
| --- | --- |
| macOS | Cmd+/ |
| Windows and Linux | Ctrl+/ |

On the page you can change a shortcut, turn one off, or make Enter start a new line in Code. The defaults follow your keyboard layout.

**Last stop: the message box.** Open a chat in Chat or a task in Cowork and look below the box where you type. The release placed the model picker in a row there. A Cowork task has two more controls in that row, the folder picker and the permission picker. The change was described for a chat or task that is already open.